The Langfuse plugin for Claude Code includes reference material alongside its workflows and skills. The references cover two subjects: error analysis and LLM judge calibration. They are listed among the plugin's key capabilities, next to guided instrumentation, prompt migration and CI/CD gating. Langfuse, the platform the plugin works with, is an open-source LLM engineering platform for tracing, prompt management and evaluation.